A technical writer has tuned her terminal to use a thin blinking bar as the text marker. Inside Claude Code's prompt she sees a solid block, which makes it harder for her to tell where she is typing.

The block is drawn by Claude Code. Setting `CLAUDE_CODE_NATIVE_CURSOR` to `1` puts the terminal's own cursor at the input caret, and that cursor follows the terminal's blink, shape and focus settings. In Windows PowerShell:

```powershell
$env:CLAUDE_CODE_NATIVE_CURSOR = "1"
claude
```

The variable works in one direction only. Claude Code reads `0` exactly as it reads an unset variable, so a colleague whose session already shows the terminal's own cursor can't get the drawn block back by setting `0`.